`/brand-review` is the command that starts the `brand-review` skill in Anthropic's Marketing plugin, found in the anthropics/knowledge-work-plugins repository. The skill's front matter gives this hint for the command's argument:

```yaml
argument-hint: "<content to review>"
```

Typing the command is one of two triggers. The skill also applies when a user asks to review, check or audit content against brand guidelines.